`scripts/install.sh` in the anthropics/commerce-agents repository installs `merchant_agent_sdk`, the package that runs the merchant agent on the Claude Agent SDK, together with its dependencies. The CLI that the SDK starts comes bundled with `claude-agent-sdk`. For credentials, the package accepts one of two things: an `ANTHROPIC_API_KEY`, or a Claude Code installation that has already been authenticated. Other platforms are covered in `docs/deployment.md`.